A build engineer is gathering the inputs for the Claude apps gateway container image on AWS and wonders where the gateway program itself comes from, since she sees no separate download for it.

The gateway is a subcommand of Claude Code. The Terraform deployment in `examples/gateway/aws/terraform` of anthropics/claude-code expects the prebuilt linux-x64 `claude` binary at `../claude`, which places it in the `aws/` directory one level up. This file is the Claude Code release binary, and it includes the `gateway` subcommand that the example's `Dockerfile` packages into a runtime image.

If she wants to verify what she fetches, the example's `setup.sh` script has a download path built on `DIST_URL` and `DIST_SHA256` that gives a checksum-verified fetch of the binary.